**Proxy and Git config variables under the subprocess environment scrub**

`CLAUDE_CODE_SUBPROCESS_ENV_SCRUB=1` makes Claude Code remove credentials from subprocess environments, yet two groups of variables pass through untouched. `HTTP_PROXY` and `HTTPS_PROXY` stay in place, including any username and password written into the URL; the Claude Code sandbox can also set these proxy variables itself for sandboxed commands. `GIT_CONFIG_COUNT`, `GIT_CONFIG_KEY_<n>`, and `GIT_CONFIG_VALUE_<n>` stay in place as well, regardless of what they contain.